Henrik maintains the tooling for a robotics lab. A researcher shows him the card `Your organization's launcher didn't start Claude Code`, and Henrik is puzzled. The lab's wrapper script exists, is executable, and does call Claude Code, albeit a copy installed long ago and never updated.

The age of that copy is a likely cause. Claude Desktop on 3P starts Code sessions through the lab's corporate launcher, the organization's program for starting Claude Code, and passes options along. A much older Claude Code version can exit at once because it doesn't know one of those options, and Claude Desktop then shows this card. A version that isn't accepted but does start gets a different card, `Your organization's launcher started a different Claude Code version`. Henrik should make the launcher run the Claude Code engine at the path that Claude Desktop passes in place of the old copy.